Dictation in Claude for iOS or Android begins from a new chat. After opening the app and starting the chat, the user taps the microphone icon on the right side of the chat input field and speaks the prompt. Tapping the arrow icon sends it. On the very first use, the app also asks for a preferred language.